**Prompt caching and progressive discovery in MCP hosts**

Prompt caching can conflict with progressive discovery, the Model Context Protocol (MCP) host pattern of loading tool definitions into context only as needed. Most model providers cache the prompt prefix, and that prefix includes the `tools` array. Adding or removing tool definitions in the middle of a conversation invalidates the cache. The resulting miss can cost more tokens than the definitions that were removed.